**Which date belongs in the customer's contract?**

A buyer evaluating a cloud misconfiguration scanner asks its vendor how long the underlying model will stay in service. The vendor's developer, whose verified company builds on Claude Mythos 5, has been guessing "a couple of years" on sales calls.

Anthropic publishes a firmer answer. Claude Mythos 5 has the lifecycle status "Active (verification required)", meaning it is in service for organizations verified through Anthropic's verification programs. Its retirement is set at not sooner than June 9, 2027, which falls one year after the release date of June 9, 2026.

That date is a floor. It marks the earliest retirement could happen, and it is not an announced shutdown day. The developer can cite June 9, 2027 as the commitment, and should avoid promising that Claude Mythos 5 lasts beyond it.